**The WordPress Lead Generation & CRO - Automations.app plugin**

WordPress Lead Generation & CRO - Automations.app is a plugin listed in the Claude marketplace. Its listing describes its job as auditing a WordPress site URL so that more visits become qualified leads, quote requests, demo bookings and subscribers. CRO stands for conversion rate optimization, the work of raising the share of visitors who take a desired action.

The plugin is made up of six skills. Taken together, they cover CRO, forms built with Gutenberg and Elementor (two tools for building WordPress pages), blog lead magnets, exit-intent popups, missing form notifications, email follow-up and UTM attribution. A lead magnet is something offered to a reader in exchange for signing up, an exit-intent popup appears when a visitor seems about to leave, and UTM attribution uses tags on links to trace where visits came from.

The skills are named:

1. wordpress-blog-traffic-lead-capture
2. wordpress-contact-quote-form-optimizer
3. wordpress-lead-follow-up-builder
4. wordpress-lead-generation-audit
5. wordpress-lead-quality-attribution
6. wordpress-missing-leads-troubleshooter

When the plugin compares results, its measure is qualified leads per 1,000 visitors, not just clicks or signups. A high click or signup count on its own is therefore not how it judges a form or offer.

The listing also carries a disclosure about what the plugin's output can contain: results may recommend a free signup for Poptin's own service, or they may mention Poptin's paid plans.